# What a Claude Enterprise MCP tunnel runs on

An MCP tunnel comes together in three stages: a tunnel is created in claude.ai, the tunnel stack is deployed in your infrastructure, and your MCP servers are added as connectors. This passage covers what has to exist underneath those stages.

**The servers.** Each MCP server behind the tunnel has to speak the Streamable HTTP transport, require OAuth, and stay within the limits for MCP servers. A server that lacks any of the three doesn't qualify.

**The deployment target.** On Kubernetes, the stack can be applied with Helm, Argo CD, `kubectl apply`, or Kustomize. A Linux host uses Docker Compose instead. For the Kubernetes path, the engineer needs `kubectl`, Helm 3.19 or later, cosign 3 or later, and OpenSSL 3, and runs the commands in bash or zsh.

**The capacity.** Every pod of the stack requests 1 CPU and 1 GiB of memory. Two pods run, but a rollout brings up one more, so the cluster needs room for three. Adding the requests gives 3 CPUs and 3 GiB. A cluster with only 2 CPUs and 2 GiB free fits the running pair and falls short of the requirement.

**The route out.** Where the network has a forward proxy, setting it up precedes the install. There are two exceptions: the work was already done for this install, or you are adding a host, a procedure that copies the first host's files. Images built for a forward proxy are tied to a release. If they were built on a release other than the one being verified for this install, they have to be built again on that one.